Billing as the most capable model for cybersecurity and biology research does not mean a model is the latest in its line. The verification-required model that Anthropic released with that description on June 9, 2026 has a newer counterpart, Claude Mythos 5.2, which is now the current Mythos model. Developers planning the move can consult a migration guide covering the differences. The earlier model they would be leaving is Claude Mythos 5.